**Fence length for Claude eval case text in markdown**

A fence is the run of backticks that opens and closes a markdown code block. When the input text of a Claude app eval case goes into such a block, the fence must be longer than any run of backticks within the text. Otherwise a line of backticks in the case can close the block. Here the case contains three-backtick lines, so a four-backtick fence wraps the case:

`````markdown
````
Why does this fail?
```
total = price *
```
````
`````